Once a subagent's request reaches your client in Claude Managed Agents (beta), the kind of request decides which event you post back, and the server picks the correct session thread for it automatically. A request for permission to run a tool is answered with `user.tool_confirmation`, which carries `tool_use_id`. A request for the output of a custom tool is answered with `user.custom_tool_result`, which carries `custom_tool_use_id`.